**Troubleshooting: HTTP 400 from Create External Storage**

*Symptom.* A call to the Claude API's beta endpoint `POST /v1/organizations/external_storage`, sent with `anthropic-beta: efs-2026-10-01`, returns status 400 instead of registering your bucket. External Storage is a bucket in your own cloud account that receives inference data from the Workspaces it is attached to.

*First step.* The status alone does not identify the cause, since several codes share it. Open the response body and read `error.details.error_code`. Keep in mind that this endpoint, like any method, can also fail with one of the API's general HTTP errors.

*If the code is `grant_required`.* Anthropic's approval is missing. The approval can be missing for the organization or for the Workspace. When the storage is bound to a user profile, it can be missing for that profile. Contact your Anthropic account team.

*If the code is `organization_not_eligible`.* External Storage isn't offered to your organization. Read the error's `message`. It either names the kind of organization or, if it names no kind, tells you to contact your Anthropic account team.

*If the code is `provider_not_allowed`.* This request can't use External Storage on the cloud provider that it chose. The provider is set by `provider_config.type`, which is `aws` for Amazon S3 or `gcp` for Google Cloud Storage. The error's message gives the reason.

*If the code is `unsupported_region`.* The value in `provider_config.region` is not a region where External Storage is available. For a Google Cloud Storage bucket, the value must be a supported single region such as `us-east5`; dual-regions and multi-regions aren't supported.